If only some of the settings returned by an organization's bootstrap server take effect in Claude Desktop, three causes are likely for the missing ones: origin pinning dropped them, they are structurally excluded, or they did not pass schema validation. (When the app shows **Apply settings from your organization?** instead, nothing has been applied because consent is pending.) The dropped keys and the reasons are written to the desktop log, found at `~/.config/Claude-3p/logs/main.log` on Linux, `%LOCALAPPDATA%\Claude-3p\logs\main.log` on Windows, and `~/Library/Logs/Claude-3p/main.log` on macOS.